A platform engineer named Sofia operates the Claude apps gateway for her company and has named an Amazon Bedrock guardrail in a header in managed settings. After upgrading, she sees a new warning in the start-up log and wants to know what it means.

Claude Code 2.1.319 added this warning to the gateway. It appears when managed settings name an Amazon Bedrock guardrail in a header, which the gateway doesn't forward, and no `bedrock` upstream sets a `guardrail`. To address the condition, Sofia sets `guardrail` on a `bedrock` upstream.

The same release added two more gateway startup warnings that she may meet:

- One is for upstreams that mix AWS GovCloud with other upstreams.
- One is for base URL variables in the gateway's environment.